A freelance web consultant is adding code analysis to her Claude Code environment, and she wants it to include scanning for secrets. She wonders which piece of software puts that scanning in place, and at what moment.

With SonarQube Agent Plugins, the plugin in the Claude marketplace that integrates SonarQube code quality and security analysis into Claude Code, the answer is the SonarQube CLI (command-line interface). According to the plugin's listing, secrets-scanning hooks and MCP server registration are both installed by the SonarQube CLI as part of setup.

Her route therefore runs through the CLI setup. The plugin provides a guided skill for setting up the SonarQube CLI, and during that setup the CLI registers the MCP server and installs the hooks. The plugin also includes a startup check for CLI wiring, alongside its namespaced slash commands.